**Q: The litigation-legal plugin wants an attorney's review before I record a settlement acceptance, and I don't have one. Where does it suggest I look?**

For non-lawyer users at its settlement-acceptance gate, the `matter-update` skill in the litigation-legal plugin of anthropics/claude-for-legal says that a professional regulator's referral service is the fastest starting point for finding a licensed attorney, solicitor, barrister or other authorised legal professional. It names the body by jurisdiction:

- United States: the state bar
- England and Wales: the SRA or the Bar Standards Board
- Scotland, Northern Ireland, Ireland, Canada and Australia: the Law Society

For anywhere else, the skill points to that jurisdiction's equivalent body.